A volunteer named Declan takes over a food bank's Go scheduling script, untouched since early 2025. He updates the Claude client library to its first stable release and gets a screen of compile errors, some about constructor functions and some about checks for whether a value exists.

He has crossed more than one breaking release of the Anthropic Go SDK (anthropic-sdk-go). Version 0.2.0-beta.1 (2025-03-25) was the breaking migration to v2. Version 1.0.0 (2025-05-21) had two breaking changes: it renamed the variant constructors and removed "is present".

The constructor errors call for the new variant constructor names from 1.0.0, and code that relied on "is present" has to be rewritten because it was removed. Since the script predates 2025-03-25, Declan must also handle the v2 migration, along with the renames in 0.2.0-beta.4 (2025-05-18), another breaking release between the two.